"One moment, I'll see which kennels are free" is the kind of sentence that a pet-boarding chat shows while its availability check runs. After the developer tries another Claude model, the sentence stops showing up in the widget, which renders only `text` blocks.

On the Claude API, a remark that Claude makes before a tool call can arrive in one of two places. It is either a `text` block or, on some models, a progress update inside a `thinking` block. A widget that reads only `text` blocks misses the second form.

The developer should inspect both block types in the assistant message that contains the `tool_use` block. Whichever form the remark takes, the code sends that assistant message back whole with the tool result, keeping its thinking blocks unedited and in their original order.